**First time setting up agent identity. Is there a "test connection" step when I add the credential, or do I have to check it myself?**

You check it yourself. Adding a `wag` credential for workload authorization grants (beta, by request, in Claude Managed Agents) doesn't contact the MCP server at all, so creation proves nothing about the connection.

Start a session that references the vault, then send a message the agent can handle only by using one of the server's tools. For a ticketing server, ask it to look up a ticket. If the tool call requires approval, confirm it. Then read the session's events. An `agent.mcp_tool_result` event containing the tool's output means the setup works. An error in its place means that Anthropic couldn't get a valid token or that the server rejected it.